The `aws:SourceArn` value in a KMS key policy for customer-managed encryption keys (CMEK) on Claude Platform on AWS can be a JSON array of full workspace ARNs. Set that way in both service principal statements, it limits every call on the key, including `kms:DescribeKey`, to the listed workspaces:

```json
"ArnLike": {
  "aws:SourceArn": [
    "arn:aws:aws-external-anthropic:<REGION>:<AWS_ACCOUNT_ID>:workspace/<WORKSPACE_ID>"
  ]
}
```

`<WORKSPACE_ID>` begins with `wrkspc_`. With the arrays in place, the `StringEquals` entry listing compartment IDs becomes optional.